Priya leads a twelve-person web team on a Claude Team plan. She wants developers to hand tasks to Claude Code and close their laptops, and she assumes this means renting servers to run the work. Their build needs no private services or special tools.

She needs no servers. Claude Code cloud sessions, meaning sessions that run somewhere other than a developer's machine, execute in Anthropic-hosted environments by default. These need no infrastructure to run or maintain, and they serve most teams better.

The alternative, self-hosted environments (public beta on Team and Enterprise plans, off by default), is meant for teams whose network, tooling, or compliance requirements call for keeping execution on infrastructure they control. Choosing it would make Priya's team responsible for building and maintaining the image for the runners that execute sessions, operating that fleet, and controlling its network.